A streamed Claude response in the Anthropic Python SDK can be stopped in two ways. Leaving the `with` or `async with` block that wraps `client.messages.stream()` cancels the stream automatically. To abort the request earlier, while still inside that block, call the stream's `close()` method, written `await stream.close()` with the async client.

```python
with client.messages.stream(
    max_tokens=1024,
    messages=[{"role": "user", "content": "Tell me a long story."}],
    model="claude-sonnet-5-6",
) as stream:
    for text in stream.text_stream:
        print(text)
        break
    stream.close()  # abort now instead of at block exit
```

The snippet assumes that `client` is a synchronous `Anthropic` client.